# How to Trace an OIDC Federation Issuer's History with the Claude API

An OIDC federation issuer is the registration of an external identity provider that federation rules can trust for workload authentication. These steps rebuild an issuer's history from GET `/v1/compliance/activities`.

1. **Find the registration.** Filter the feed with `activity_types[]` set to `platform_federation_issuer_created`. Each result is a `PlatformFederationIssuerCreated` object. Pick the one whose `issuer_url` is your provider's URL, then note its `federation_issuer_id`, a tagged ID such as "fdis_...", and its `jwks_source`, which tells how token-signing keys are obtained.

2. **Record the key location.** If `jwks_source` is "explicit_url", read `jwks_url`, the fixed URL where the issuer publishes its token-signing keys. That field is present for no other source. If `jwks_source` is "discovery", look for `discovery_base`, the base URL for the OIDC discovery document. It appears only with "discovery" and holds a value if a custom base was registered.

3. **Collect the changes.** Filter on `platform_federation_issuer_updated` and keep the activities with the same `federation_issuer_id`. The `updates` array is optional, so handle its absence.

```python
def issuer_changes(activities, issuer_id):
    for a in activities:
        if (a.get("type") == "platform_federation_issuer_updated"
                and a["federation_issuer_id"] == issuer_id):
            for u in a.get("updates") or []:
                yield u["type"], u["previous_value"], u["current_value"]
```

4. **Read each entry.** In this Python snippet, `u["type"]` is the issuer field that changed. It is one of `ca_cert_pem_sha256`, `check_jti`, `discovery_base`, `issuer_url`, `jwks_keys_sha256`, `jwks_polling_disabled_at`, `jwks_source`, `jwks_url`, `max_jwt_lifetime_seconds`, `name` or `unspecified`. Both `previous_value` and `current_value` are strings.